**Worked example: an upsell with the Humantic AI plugin**

An account manager wants to sell more to an existing customer and has the Humantic AI plugin for Claude. The plugin's marketplace listing shows the Verified developer tier, the label for plugins from developers whose identity Anthropic has verified. The scenario is illustrative, and what each skill does is taken from that listing.

The account manager begins with the expansion-play skill, which is intended for sellers and account managers pursuing an upsell. The skill checks that the customer's current deployment is demonstrably working. After that check, it finds what else the customer should be buying, which person to raise it with, and when to raise it.

Suppose that several people at the customer will decide on the purchase. The buying-committee skill maps and manages such a group. It covers how each member thinks and where the members will agree and clash. It also addresses the order in which to approach them, how to equip a champion, and who is missing.

The account manager then needs to write to these people and turns to the sales-email skill, which writes or rewrites a sales email so that it matches the person receiving it. One message to several stakeholders is among the cases it covers. If a stakeholder answers, the skill handles the reply, and if nobody answers, it handles a follow-up after silence. First-pitch emails and rewrites of an existing draft are also within its scope.